`created_at` and `expires_at` are the two datetime fields of a `BetaAPIKey` object, which the Claude API's beta Disable API Key endpoint returns. `created_at` is an RFC 3339 datetime string that says when the API key was created, for example `2024-10-30T23:58:27.427722Z`. `expires_at` uses the same format to say when the key expires, and it is `null` if the key never expires.